**`gcloud kms keys get-iam-policy` and CMEK verification**

`gcloud kms keys get-iam-policy` checks the grant to Anthropic's service account on a customer-managed encryption key (CMEK) in Google Cloud KMS:

```bash
gcloud kms keys get-iam-policy <your-key-name> \
  --project=<your-project-id> \
  --location=<region> \
  --keyring=<your-keyring-name>
```

The domain restricted sharing organization policy blocks that grant, so add an exception. Verification also fails when the organization label is wrong (it needs your Anthropic organization ID in lowercase) or when the key's primary version is disabled or destroyed instead of enabled.